Summarization and highlight extraction were the two tasks behind new end-user features that one customer built with Anthropic's Batches API, the service for sending queries to Claude in asynchronous batches. Anthropic's October 8, 2024 announcement named that customer in a spotlight: the question-and-answer platform Quora, whose content is user-based.